AIKKA, the Claude-powered voice survey tool built by the community lender Pacific Community Ventures (PCV), lets clients answer questions aloud in their native language. Its underlying technology supports a broad range of languages. PCV's own testing, however, has confirmed accuracy specifically in four of them, according to the Claude case study: English, Spanish, Hindi and Punjabi.